An operations lead at a recruiting agency keeps an inventory of every tool that her team adds to Claude. A colleague has asked for a LinkedIn advertising plugin, and she needs to record what comes with it and which address it reaches.

The marketplace listing for LinkedIn Ads Skills by PaidSync.ai names seven parts. One is a connector called Paidsync, which connects to `mcp.paidsync.ai` and is how the skills work live instead of from Campaign Manager exports. The other six are skills:

- `linkedin-account-audit`
- `linkedin-campaign-build`
- `linkedin-conversion-tracking-check`
- `linkedin-lead-gen-forms`
- `linkedin-results-recap`
- `linkedin-wasted-spend`

Her inventory entry therefore has one connector with its address and six skills, each named for its job: auditing an account, planning a campaign, checking conversion tracking, handling Lead Gen Forms, recapping results and finding wasted spend.